# Questions from people moving from the Claude Code chat panel to the CLI in VS Code

**Can the Claude Code CLI pick up a conversation that I started in the VS Code extension's chat panel?**
Yes. Run `claude --resume` and choose the conversation. Run the command from the folder in which the conversation began.

**Does the CLI know what I have open in the editor?**
As long as it is connected to VS Code, it does. Each prompt goes out with your editor selection and the path of the active file.

**How do I tell whether a selection went along with my prompt?**
The CLI's transcript prints `⧉ Selected N lines from <file>` whenever a selection is part of the prompt.

**How can I limit that for all files?**
Switch off two settings of the extension, **Attach Selection** and **Attach Open File**. Both need to be off.

**Who can read the token that the CLI uses to connect?**
The extension runs a local MCP server named `ide` and keeps its auth token in a lock file. On macOS and Linux that file has `0600` permissions, so the user running VS Code is the only one who can read it.

**I looked in `~/.claude/ide/` and the lock file isn't there. Where else could it be?**
Check how VS Code was launched. With `CLAUDE_CONFIG_DIR` present in VS Code's environment at startup, the extension writes the lock file to `$CLAUDE_CONFIG_DIR/ide/`.